**Content hosted outside the US: can the ip-legal takedown skill draft the local notice?**

No, non-US regimes fall outside what it handles. The `/ip-legal:takedown` skill in Anthropic's claude-for-legal repository is built around the DMCA, which is specific to the United States. For the EU DSA, the UK OSA, the India IT Rules and other regimes, its instruction to Claude is to "flag and route," meaning raise the issue and send the matter elsewhere. If the service provider, content or infringer sits outside US jurisdiction, Claude is told to flag that before drafting, since an EU DSA notice, UK OSA notice or local-regime instrument may be needed instead of, or in addition to, a DMCA notice.